In signals-guide.md, the interpretation guide used by the Common Room plugin's account-research skill, login frequency appears twice among the 1st-party product signals. A spike in logins is taken to mean increased engagement, and the suggested step is a follow-up to understand why it happened. A drop in logins is taken to mean a risk of disengagement or churn, that is, of losing the customer, and the guide says proactive outreach is needed.